**Files with no inferable kind in `ant apply`**

A file of no inferable kind has no top-level `type` field, isn't directly in a resource directory like `agents/`, and has no kind prefix in its name. READMEs and CI configuration are typical. `ant apply` (`ant` CLI 1.30.0 or later) skips these while walking a directory. Naming one on the command line changes the outcome according to format: Markdown is treated as a Claude API agent, whereas YAML or JSON produces an error.